**Testing an app that has both a backend and a frontend**

Some local apps need two processes running before a browser test makes sense, for example a backend started with `python server.py` and a frontend started with `npm run dev`. Each process gets its own `--server` command and `--port` number (3000 and 5173 below) on the same command line. The helper that handles this is `scripts/with_server.py` from the webapp-testing skill in Anthropic's anthropics/skills repository.

```bash
python scripts/with_server.py \
  --server "cd backend && python server.py" --port 3000 \
  --server "cd frontend && npm run dev" --port 5173 \
  -- python your_automation.py
```